`claude_artifact_id` on the Claude Compliance API activity `claude_artifact_exported` is a required string holding the tagged ID of the artifact. That ID is how the export record, returned by `GET /v1/compliance/activities`, identifies the artifact involved. The artifact's title, the file name and the contents are not recorded in the activity.